Tunnel clients get disconnected when the token that they use is rotated, which makes rotation the wrong move during an upgrade of an MCP tunnel in Claude Enterprise. The rule covers tunnels on release 3.0.0 or later, and the credential in question is the Beta token. Check whether the tunnel's page in claude.ai shows a **Beta token** before upgrading, and if it does, don't rotate it for the upgrade.